An IT administrator, Farah, is reviewing a Claude Code add-on that a developer wants to share with colleagues. She needs to know which environment variables it touches, and her plan was to read each file line by line.

The add-on is a mod, a Claude Code plugin whose functions run on events and use the mods API, named `$` (v2.1.287 or later). One shell command gives her a summary without running the mod's code or starting a session:

```bash
claude plugin validate ./first-mod
```

The output can include `env reads:` and `env writes:` lines. These list the environment variables that the module reads or sets with `$.env`. It can also include `state reads:` and `state writes:` lines, which list the `$.state` values that the module reads or writes. Farah uses the first pair to answer her question and the second pair to see what state the mod handles.